**Exceptions raised by `fork_session()`**

`fork_session()` in the Python Agent SDK, which copies a session's transcript into a new session, raises `ValueError` in these situations: `session_id` or `up_to_message_id` is not a valid UUID, the session has no messages, or `up_to_message_id` matches no message in the transcript. It raises `FileNotFoundError` when the session cannot be found.

```python
from claude_agent_sdk import fork_session

try:
    forked = fork_session("550e8400-e29b-41d4-a716-446655440000")
except ValueError as error:
    print(f"Cannot fork: {error}")
except FileNotFoundError:
    print("Session not found")
```